Seventeen models think between tool calls with available status on Claude Models on Google Cloud (Anthropic managed), whether the agent runs in Managed Agents or calls the Messages API. Listed by family, they are Claude Haiku 5.5; Sonnet 4.6, 5, 5.5 and 5.6; Opus 4.6, 4.7, 4.8, 5, 5.5 and 5.6; Mythos 5, 5.1 and 5.2; and Fable 5, 5.1 and 5.2. Claude Haiku 4.5 and Claude Opus 4.5 get this behavior, interleaved thinking, only in beta on the Messages API and only under the deprecated extended thinking.